An engineer who joins an incident channel where someone else has already set up a Claude on-call agent needs a short orientation. Anthropic's oncall-kit covers that case in a single page, and all the interactions it explains happen in the channel, which makes opening the repository optional. The page is `ONBOARD.md` in the GitHub repository anthropics/oncall-kit.